# How to set CORS on the services the Claude Office add-in calls

The Claude Office add-in fetches from inside the Office taskpane, as a browser does. Its requests to `bootstrap_url` (the admin-hosted endpoint returning per-user config), to each `mcp_servers[].url` and to each `skills[].url` all need `Access-Control-Allow-Origin: https://pivot.claude.ai` on the response. Without that header the server returns 200, the browser blocks the response, and the add-in's logs give no reason. Anthropic's claude-for-msft-365-install bootstrap guide calls this the most common cause of "it's not working."

1. **Set headers on the bootstrap handler.** The recommended preflight response is:

```
Access-Control-Allow-Origin:  https://pivot.claude.ai
Access-Control-Allow-Methods: GET
Access-Control-Allow-Headers: Authorization, X-Claude-User-Agent, *
```

The guide describes `*` for request headers as safe, since security comes from the Entra token and not from header filtering, and it keeps preflights working if the add-in adds headers later. Keep `Allow-Origin` pinned to `https://pivot.claude.ai`.

2. **Configure `OPTIONS` behind API Gateway or Cloud Functions.** The browser sends this preflight before any request with custom headers.

3. **Add CORS to internal MCP servers.** The setting lives on the MCP server itself. Public servers such as Linear and Atlassian already allow the origin, while internal ones almost certainly do not until it is added.

4. **Open up the OTEL collector.** For `otlp_endpoint`, set `cors.allowed_origins` on the OTLP/HTTP receiver, because most collectors default to same-origin only.

5. **Check failures in devtools.** On Windows, right-click in the taskpane and choose Inspect; on Mac, attach through Safari's Develop menu. In the Network tab, a CORS block appears as a failed request with no response body, alongside a console error naming the origin.